For a Claude Code plugin with 5-15 commands that share one abstraction level and fall into no obvious categories, the layout can stay minimal. Files such as `build.md` and `test.md` go side by side in one `commands/` directory, which requires no configuration, is easy to browse and gives fast discovery. Anthropic's plugin-structure skill, in `component-patterns.md`, names this arrangement the flat structure.